**What format does the chat history take, and is there a cap on how many messages I can send?**

In the beta Claude Messages API (`POST /v1/messages`), prior conversational turns go in the `messages` parameter, an array in which every item must be an object with a `role` and `content`. The smallest case is one `user` message:

```json
[{"role": "user", "content": "Hello, Claude"}]
```

You can also include several `user` and `assistant` messages:

```json
[
  {"role": "user", "content": "Hello there."},
  {"role": "assistant", "content": "Hi, I'm Claude. How can I help you?"},
  {"role": "user", "content": "Can you explain LLMs in plain English?"}
]
```

The model then generates the next message in the conversation. A single request is limited to 100,000 messages.